An identity administrator wants the token that renews each employee's Microsoft 365 session to remain with the operating system's sign-in component. He pushes a setting for this to Claude Desktop on 3P, the third-party deployment, and then sees a few laptops opening a browser to sign in.

The setting is right for his goal:

```json
{"microsoftAuthBroker": "required"}
```

With `required`, the refresh token stays held by the OS identity broker, which is Web Account Manager on Windows and the Company Portal SSO extension on macOS. Sign-in fails when the broker is missing, and Linux, having no broker, does not support this value.

The browser sign-ins point to outdated apps. An older version treats `required` as `disabled`, the browser-only value, so it signs in through the browser. All devices should be updated first, and `required` set afterwards. The `microsoftAuthBroker` key itself dates from version 1.19367.0.